Anthropic's analytics skill, per the data team's June 3, 2026 article, has one canonical source: the data repo. When a change merges, the skill syncs automatically to a plugin marketplace for IDE users and to cloud-storage blobs for hosted apps that read a single file, and it is served directly as resources over MCP. The team designed it for portability from the start, with no hardcoded repo paths or surface-specific namespaces. Its requirement is that the skill give the same answer in Slack, the IDE, a dashboard tool and standalone agent sessions.